**Could I just copy a standard list of AI best practices and call it my values statement for the K-12 AI fluency course? It would save time.**

That would miss the point of the exercise. Claude Academy's AI Fluency for K-12 Educators course says a personal set of AI values only works if it reflects how you actually work, and generic best practices don't do that. In Lesson 8, "AI's constitution, pedagogy, and you," the AI value document is meant to be a real first draft grounded in your own context. You build it from the context document you developed earlier in the course, then edit out anything that isn't true of you.